After saving its digest, the reg-feed-watcher skill (regulatory-legal plugin, Anthropic's claude-for-legal repository) tells the user where the file is and offers two options: share it as-is, or convert it to .docx with Pandoc.

```
pandoc <path> -o <path>.docx
```

If the write fails because of permissions, a missing directory the user didn't authorize creating, or the disk, the skill falls back to chat-only output and says so. It does not silently drop the file request.